No DNS proof and no wait for Anthropic's approval: that's the outcome when you delete a redirect URI from a published app, rearrange the list, or add an address hosted on `[::1]`, `127.0.0.1`, or `localhost`. Check the app's state in the Claude Console before relying on it, because an app that's being reviewed needs a proven homepage domain for these edits too. The exemptions come from the domain rules of Sign in with Claude, a beta service.